**Adding credentials to a vault and listing them (Python, beta)**

Credentials belong to a vault, so adding one or enumerating them begins with a vault ID. The path is /v1/vaults/{vault_id}/credentials in both cases: a POST produces a `BetaManagedAgentsCredential`, and a GET produces `SyncPageCursor[BetaManagedAgentsCredential]`. The Anthropic Python SDK mirrors that nesting in its beta namespace, where the two calls are `client.beta.vaults.credentials.create(vault_id, **params)` and `client.beta.vaults.credentials.list(vault_id, **params)`. The name `client` refers to the SDK client, and `**params` stands for keyword arguments.

```python
in_vault = client.beta.vaults.credentials.list(vault_id, **params)
```